**Q: Every new colleague who joins our Claude for Government organization turns up unable to send messages. The Readiness page has "Allocate seats" open. Is that related, and can I sort it out as the org owner?**

It is related. When the **Allocate seats** check is unfinished, new members arrive without a seat, and they cannot send messages.

Clearing it falls to your tenant administrator or to the organization that manages your billing account, so that is where to take the request. Don't confuse it with **Assign seat tiers to members**, a separate readiness check that the organization owner clears on the **Users** page when a seat is free. Tenant administrators can handle steps waiting on them from the tenant Readiness page.